Marta, a translator, spent an afternoon polishing her standing directions to Claude about tone and terminology, and she asks the help desk which file keeps them. She uses Claude Desktop on third-party (3P), where user-level preferences set in the app go into `cowork_account_settings.json`, found at `local-agent-mode-sessions/.../cowork_account_settings.json` in the application-data directory. The text she entered under **Instructions for Claude** is there, along with preferences such as her locale and the memory toggle. In Claude Desktop 20.3155.0 or later, the same file also holds the name that she wants Claude to call her. Her picture is stored separately: from version 20.3155.0, the profile photo chosen under **Settings > Account** is in `local-agent-mode-sessions/.../cowork_profile_photos.json`.